The Claude bill at a language-school marketplace doubled, and nobody can say which part of the product caused it. A developer's first idea is to add a logging wrapper around every call and wait a month.

There's no need to wait. The Usage and Cost Analytics API (beta) gives code access to an organization's historical token usage and cost, so the past period can be examined directly. For a Claude Console organization, the data is similar to what the Console's Usage and Cost pages show.

The developer chooses how to break it down. Spend can be attributed by workspace, by API key, by model, by service tier, or by the identity that made each request, meaning a user or a service account. Costs in USD come from `GET /v1/organizations/analytics/cost`, and token and request counts come from `GET /v1/organizations/analytics/usage`.